**When zero data retention decides BAA coverage for Claude Code**

Zero data retention (ZDR), rather than the HIPAA configuration, determines whether one kind of Claude Code session falls under Anthropic's Business Associate Agreement (BAA). The HIPAA configuration is the Claude Enterprise setting that covers local Claude Code and Cowork sessions, and this kind of session runs without it even when the organization has it applied. The case is Claude Code used with a Claude Console API key. It is available either way, but protected health information (PHI) may be processed only when the Claude Console organization has ZDR turned on.